**Generic versus specific: four contrasts from a sample P&L narrative**

A monthly profit-and-loss (P&L) narrative explains a business's results to its owner in ordinary sentences. The worked example in the month-end-prep skill of Anthropic's Small Business plugin, written for the sample candle maker Cascade Candle Co. for March 2024, lists what makes its narrative work. Four of those points pair a weaker habit with the preferred one.

| Part of the narrative | Weaker habit | What the sample does |
|---|---|---|
| Opening | A preamble | Leads with the headline number: USD 4,150 net, up 34% from February |
| Sales | Mentioning "top sellers" | Names the "Lavender + Sage three-pack" |
| Margin | Percentages alone | Adds a dollar figure, roughly USD 200/month at current volume |
| Watch list | "keep an eye on expenses" | Gives specific, actionable items |

The margin row involves the most work. Gross margin, the share of revenue left after cost of goods sold, slipped from 62% to 60%. The narrative traces the drop to beeswax from a new supplier running about 8% higher than the old one, sizes the monthly cost in dollars, and proposes either talking to the supplier or comparing prices before the next order is placed.

The watch list, a short set of items to follow in the coming month, shows the same preference for detail. Its first item asks whether the slowdown after the March 8 Spring Collection launch stabilizes or continues in April. Its second returns to the supplier issue with a direct instruction: "Beeswax pricing — lock in a rate if you can."